To describe an application for the coding agent in Anthropic's archived re:Invent 2025 demo, a build plan is divided into XML-style elements. They include `project_name`, `overview`, `api_contract`, `core_data_entities`, `pages_and_interfaces`, `core_functionality`, `aesthetic_guidelines` and `final_integration_test`. Stack choices go in `technology_stack`, which nests `frontend_application`, `data_layer` and `build_output`, while `infrastructure` nests `cdk_stack`, `cdk_testing` and `database_design`. All of them sit inside a `<project_specification>` root, as laid out in `prompts/BUILD_PLAN_TEMPLATE.md` of anthropics/riv2025-long-horizon-coding-agent-demo.